**Troubleshooting: reading the logs of a Claude and Wolfram Alpha integration**

These entries compare common surprises with the recorded output of the Claude Cookbook's April 3, 2024 recipe, which connects a `wolfram_alpha` tool to the Wolfram Alpha LLM API. The recipe uses the `anthropic` Python SDK and sets `MODEL_NAME = "claude-haiku-5-5"`.

**The first content block is reasoning, not a tool call.** This matches the recorded output. When Claude requested the tool, its response held a `text` block with reasoning wrapped in `<thinking>` tags, and the `tool_use` block carrying the call came second.

**The query sent differs from what the user typed.** Claude composes the `search_query` parameter. In the recorded runs, "Calculate the square root of 1764." became "square root of 1764", while "What is the distance between Earth and Mars?" was forwarded word for word. Both forms returned results.

**The tool result is text, and much longer than the answer.** The Wolfram Alpha LLM API returned plain text under labels such as `Query:`, `Input:` or `Input interpretation:`, and `Result:`. It added unit conversions, image URLs, Wolfram Language code and a link to the Wolfram|Alpha website result. A failed request looks different, because the recipe's function returns this string when the status code is not 200:

```python
return f"Error: {response.status_code}: {response.text}"
```

**The Earth–Mars result shows two distances.** The headline section was labeled "Current result" and read 2.078 au (astronomical units) in that run, followed by conversions and light travel time. An average of 1.7 au appeared further down. Claude reported the first as the current distance, in au, kilometers and miles.